SEP-1024, the Final Model Context Protocol (MCP) proposal created 2025-07-22, counts privilege escalation among the threats that it directly addresses. It requires MCP clients with one-click local server setup to show the full install command in a consent dialog and to offer a way to cancel. With the command in view, users can identify and reject commands requesting elevated privileges. Users may still approve a malicious command despite warnings. The proposal stands as a historical record, and the current MCP specification is the authority on requirements.